**Programmatic tool calling: the selection test**

Programmatic tool calling is the better fit than standard tool use in the Claude API under either of two conditions. The first is a task that chains many tool calls. The second is a task whose intermediate results are large and ought to be filtered before they reach the context window. With the feature, Claude composes the calls into a script that runs in the code execution container, and only the final output returns to Claude.